**How a managed-agent cookbook is built in claude-for-legal**

Anthropic's claude-for-legal repository on GitHub is a Claude Code plugin marketplace that holds twelve first-party legal plugins, one vendor plugin and five managed-agent cookbooks. Each cookbook lives in its own directory, `managed-agent-cookbooks/<name>/`, and the repository's root CLAUDE.md lists four things that every one of them contains:

```
managed-agent-cookbooks/<name>/
  agent.yaml               # the orchestrator
  subagents/*.yaml         # the leaves
  steering-examples.json
  README.md
```

The file `agent.yaml` defines the orchestrator. The YAML files under `subagents/` define the subagents, which CLAUDE.md calls the leaves.

Tools are divided between those two levels. The orchestrator receives local-only tools, namely `read`, `grep`, `glob` and `agent_toolset`. MCP tools and write tools are not given to the orchestrator, and they belong to specific subagent leaves instead. CLAUDE.md names this division as the first of two cookbook rules that the script `scripts/lint-tool-scope.py` enforces.

The second rule concerns what the cookbook says about itself. A cookbook's `README.md` has a security table, and `agent.yaml` carries comments. Both must match what the YAML actually grants. In the words of CLAUDE.md, "Don't claim a tool a subagent doesn't have."

The lint is one of the validation checks that contributors are told to run before opening a pull request:

```bash
python3 scripts/lint-tool-scope.py
```